An executor author might worry that reporting unchanged tabs on every successful click will flood Claude's context with repeated text. In the Claude API's browser use tool (`browser_toolset_20260801`) that doesn't happen, and populating the `browser_state` tab report liberally costs nothing. The API skips the tab summary on a later result when the state matches what it has already rendered. The reason is that the `Tab Context` footer, the text generated from the block, is deduplicated.